Claude's code execution and file creation feature, which lets Claude run code to build files in a conversation, fits work that would otherwise call for specialized software skills. Typical tasks include building financial models in Excel with working formulas, running advanced analyses on uploaded data, producing reports that contain charts and visualizations, and generating presentations from documents the user already has. The user gets these results by chatting with Claude.